"I filled in the form the owner sent me, but my secret still isn't being used," a backend developer tells the platform lead. The lead wants to know whether the submission went through.

The Compliance API activity feed shows it. When a teammate submits a credential through a Claude Code agent proxy provisioning link, a one-time link generated by an organization owner, the feed records `ccr_agent_proxy_provisioning_link_submitted`:

```
GET /v1/compliance/activities?activity_types[]=ccr_agent_proxy_provisioning_link_submitted
```

Submission creates two things: the credential and a rule that starts out disabled. The credential takes no traffic until an organization owner enables it, so the developer's symptom is expected at this stage and the next step belongs to an owner. The lead will also find a `ccr_agent_proxy_credential_created` activity, because the credential emits that event itself in addition to the link event.